How can an organization tell whether anyone at Anthropic accessed its data? It can check the Activity Feed, where an event arrives within 2 business days of the access it describes. Coverage is not universal. On Claude Platform, data kept in a bucket you own, as Enterprise Frontier Safeguards (EFS, in beta) requires, gets no record. The feature producing these events, available through the Compliance API, is Access Transparency.